Before any credits are spent, a QuickDesign user should see what will be generated and what it will cost. To that end, once uploads, prompt and model selection are settled, Claude writes out the job's type, model, references, style, script length and segments, voice continuity and estimated credit cost, then asks whether to proceed or adjust duration, resolution, audio or aspect. It holds for "yes / proceed / go" or a requested change and does not infer consent from silence. The QuickDesign skill in anthropics/claude-plugins-community calls this plan summary Gate 1.